A robotics lab's cleanup script retires old Claude Managed Agents environments and waits for a confirmation notice after each step. On a second pass over the same list, it hangs forever at the archive step.

The confirmations are webhooks, and environments have four types: `environment.created`, `environment.updated`, `environment.archived` and `environment.deleted`. Two operations are silent. Re-archiving an environment that is already archived emits nothing, which is why the script waits in vain. A no-op update emits nothing either, since `environment.updated` requires at least one changed field.

Deletion behaves differently: deleting an already-archived environment does fire `environment.deleted`. No object remains afterwards, so the event is treated as final. The fix for the hang is to fetch the environment and act on its current state rather than block on `environment.archived`. That approach also covers lost deliveries, because an event is dropped after its last attempt (up to three) fails.